The `scope` field holds the OAuth scopes that a `wag` credential requests, written as one string with spaces between the scopes, for example `"scope": "tickets:read"`. It is a request only: the MCP server's authorization server determines what to grant. The field is optional, and leaving it out has two possible results. The authorization server either applies its default scope or refuses the request. `wag` credentials belong to workload authorization grants in Claude Managed Agents, a by-request beta on the Claude API.